**My cleanup script deletes old credentials from a Claude Tag Bundle, but one keeps failing with a 400. I figured read-only blocked edits, not deletes?**

It blocks both. The Claude Tag API, in beta for Claude Enterprise organizations, refuses any attempt to update or delete a read-only Bundle credential. The response has status `400`, the code `credential_read_only` in `error.details.error_code`, and this message:

```text
the credential is read-only; it is changed in claude.ai
```

If your failure carries that code, the deletion has to be made in claude.ai, and the same goes for any edit. Have the script recognize `credential_read_only`, skip that credential, and report it so that someone can handle it in claude.ai.